A farm-equipment dealer's manual indexer shows "Resuming…" after the owner lifts the spending limit, and clears it when work starts. Occasionally work never starts and the banner hangs.

The indexer uses dynamic workflow runs in Claude Managed Agents (beta), batches of threads the agent starts for many-piece work. A session can report `budget_reached` even though nothing paused at the budget is still waiting: no run, no thread, and no unread ending notice (the note to the agent that a run ended). A notice held by your own interrupt doesn't count as waiting. In that case the budget update starts nothing, and the session sends a new `session.status_idle` without `budget_reached`.

Clear the banner on that event as well as on a return to `running`. If an interrupt held the notice, send a `user.message` or read the run's `result` yourself.